A technical writer rewords an error message and refreshes a sample configuration in the Anthropic Terraform provider. In a second pull request, a colleague adds a default value. The reviewer must decide how loudly to respond to each.

The writer's work is safe. REVIEW.md in the anthropics/terraform-provider-anthropic repository treats as not breaking any change confined to `docs/`, `examples/`, tests, CI, `tools/`, `scripts/`, message wording or debug logs. The `docs/` folder is rendered from the schema descriptions by `scripts/generate-docs`.

The colleague's change may be a mild case, and REVIEW.md says mild cases get a nit, meaning a minor comment, rather than silence. Its two examples are a new default that makes every resource plan one update, and `UseStateForUnknown` dropped from a computed attribute. If the new default causes that single update, the reviewer leaves a nit.